**Pending invitations and the seat limit on a Claude Team plan**

Pending invitations count toward the seat limit of a Claude Team plan, unlike members set to "No seat assigned," who do not. As a result, "Add member" can be unavailable even though seats show as available. There are two remedies: revoke pending invitations that won't be accepted, or purchase additional seats, which only Owners and Primary Owners can do.